DoorDash CTO Andy Fang considers the return on investment (ROI) from AI somewhat more straightforward to assess in engineering than in knowledge work. Speaking with Boris Cherny in an Office Hours interview, he granted that code throughput is not a perfect metric and can be gamed, but called it directionally correct in a lot of ways. He added that the same project can get done faster with fewer people, so he wants the staff he has today using AI as much as possible.